**Adding a connection in Claude Tag**

Adding a connection is the way to change what Claude Tag sessions can reach for everyone in a Slack channel. A connection links the channel's sessions to an external service and holds that service's credentials. Users ask an admin to add one. Once it is added, the change isn't limited to the person who requested it: it applies to every session in the channel.